**In a Claude Code mod, does `on('ui.*', hook)` see other mods' UI events, or do I need `plugin` there as well?**

With no matcher, you don't need it. A hook on a wildcard event name, such as `on('ui.*', hook)` or `on('*', hook)`, still runs for every mod when you pass only the name and the handler function.

That changes once you add a matcher, the filter object in the second argument to `on`. From Claude Code v2.1.323, a wildcard with a matcher needs `plugin` in that matcher to cover other mods. Use the other mod's name without its marketplace, as in `{ plugin: 'other-mod' }`, or `{ plugin: '*' }` for every mod, which requires v2.1.323 or later.